Marcus develops on a locked-down lab network where the internal wiki is reachable but Anthropic's servers are not. When he asks Claude Code to fetch a page from that wiki, the hostname check for the fetch gets in the way, so he has been pasting page text in by hand.

Claude Code has a setting for this case: `skipWebFetchPreflight`. It skips the WebFetch hostname check and is meant for situations where Anthropic is unreachable. With the check skipped, it no longer stands between Marcus and his wiki page.

The key can go in any settings file. Marcus might add it to his user settings at `~/.claude/settings.json`, to the project's `.claude/settings.json`, or to `.claude/settings.local.json`. The lab's administrator could also include it in managed settings, which are the settings an organization deploys.